**Q: We run Claude Code on Bedrock. My understanding is that we still need the `[1m]` suffix to get the big context window on Opus. Correct?**

Not since Claude Code 2.1.287, as long as the model is Opus 4.7 or later, or Fable. That release changed Opus 4.7+ and Fable to use a 1M context window by default on Bedrock, Vertex, Foundry and the Claude apps gateway, with no `[1m]` suffix.

If you would rather stay on the smaller window, this setting keeps 200K:

```
CLAUDE_CODE_DISABLE_1M_CONTEXT=1
```

The change names only Opus 4.7+ and Fable, so it says nothing about earlier Opus versions or other models.